**Our gateway rebuilds every outgoing Claude request from current config. Could that be a problem between a pause and its resume?**

It could, so review it. With the Resumable Messages beta (header `resumption-2026-10-08`), a paused turn spans more than one request, and the feature's request rules specify which fields can change across those requests. A gateway that regenerates the body from whatever config is live might alter a field mid-turn without anyone intending it.

Compare what your gateway modifies against those rules, which sit together with the token's lifetime and size limits. One constraint on `messages` is worth building in from the start: items from `incomplete_content`, the list that shows an unfinished block, are informational and must not be sent back. If a request does fail, the feature's troubleshooting covers fixing it.